The "continue" helper in a museum audio-guide scriptwriter rebuilds its request from a minimal template holding only the model and the messages. It works until a response stops just as Claude asks the stronger model for input, and then it gets a 400.

The script uses the advisor tool, in beta on Claude's Messages API with the header `advisor-tool-2026-03-01`. When a response ends with `stop_reason: "pause_turn"`, the executor model's call to the advisor model can still be pending. It shows up as a `server_tool_use` block with no `advisor_tool_result`. A resume request without the advisor tool returns a 400 `invalid_request_error`, since that block has no tool definition to run against.

The helper must send the same definition in `tools` any time a call is pending:

```json
{"type": "advisor_20260301", "name": "advisor", "model": "claude-opus-5-6"}
```

Dropping the tool is possible only after the pending call has completed.